**Q: In a hookify rule I put the hook name in the `event` field, like `event: PreToolUse`, right?**

No. PreToolUse is one of the hook events that Anthropic's hookify plugin installs its own generic hooks on, but the `event` field in a rule's frontmatter has a separate list of values. It takes one of five: `bash`, `file`, `stop`, `prompt` or `all`. Here is a rule from the hookify help that uses `file`:

```markdown
---
name: warn-console-log
enabled: true
event: file
pattern: console\.log\(
---

Console.log detected. Remember to remove debug logging before committing.
```

Other examples in the hookify help use `event: bash` for a rule about `chmod 777` and `event: stop` for a reminder to run tests before finishing.